Fellow, a client of the customer support automation platform Kodif, implemented Kodif's AI-powered cancellation flow and found that revenue increased. Anthropic's case study explains why. Customers who initiated a cancellation often realized they had forgotten to add items to their order, and the easy modification process encouraged them to add more products instead of canceling. Overall order values rose as a result. Kodif's AI agents run on Claude in Amazon Bedrock.